Once Claude has produced outputs for an eval, something has to score them, and there are three usual candidates: a program, a person or a model. A program can match strings, a person can read and compare, and Claude can follow a prompt that tells it how to grade. In "Building evals", a Claude Cookbook recipe dated March 3, 2024, these options are called code-based grading, human grading and model-based grading.